**Where `allowManagedModsOnly` and `allowModsToOverrideDenyRules` are ignored**

`allowManagedModsOnly` and `allowModsToOverrideDenyRules` are the options of Claude Code's built-in guard, a policy mod that governs users' mods (plugins that run code inside Claude Code). They take effect only from managed settings, which an organization deploys. Claude Code ignores the same `pluginConfigs` entry in a user, project or local settings file, and in a file passed with `--settings`. An entry in one of those places neither sets an option nor loosens one that the administrator chose.